**A lost or stolen device that would never lock itself**

A lost, stolen or compromised device could have stayed fully accessible when it should have shut itself down. The decision to lock or erase was made by code running at power-on, ahead of the operating system, and it relied on a security key stored on the machine. Since that key had been left unprotected, the operating system could replace it with an attacker-controlled key and the lock-or-erase step could be delayed indefinitely. Anthropic reported in October 2026 that the flaw was found in Booz Allen's work by a Claude Mythos-class model.